**Checking effort levels for a Claude model**

Five effort levels are tracked for each model in the Claude Models API: `low`, `medium`, `high`, `xhigh` and `max`. An application that lets users pick a level can call `GET /v1/models` and see which ones a given model supports, along with whether it supports effort (reasoning_effort) in the first place. Code reading the response should allow for a null in the `xhigh` entry. This information is found in `capabilities.effort`.